The private computer environment behind Claude's file creation feature, where Claude writes code and runs programs, "transforms Claude from an advisor into an active collaborator," Anthropic said on September 9, 2025. In the division of work that Anthropic described, the user brings context and strategy while Claude handles the technical implementation. Anthropic said this shows where it is headed, which is making sophisticated multi-step work accessible through conversation.